Adjusting dynamic workflows, the beta feature of self-hosted Claude Managed Agents in which an agent writes a script that starts many agents, is called for in three situations. The first is cost, when you need to limit what a single task can spend on model requests. The second is control, when background work is running and you need to stop it. The third is policy, when code that an agent wrote is not allowed to run outside a sandbox.